**Deploying the `m365` entry with and without blocks**

The `m365` entry in `managedMcpServers` configures the remote Microsoft 365 connector for Claude Desktop on 3P, and an administrator can deploy it in two versions through a device-management tool. One version carries `toolPolicy` blocks on write tools:

```json
"toolPolicy": {
  "outlook_create_event": "blocked"
}
```

The other omits the blocks and goes to the devices of the one group allowed to use write tools. Every other device keeps the blocked version. Since blocks are enforced per device and don't change the scopes approved in Microsoft Entra, limiting a user's account also takes an Entra control.